Two capabilities decided the model choice at the code review company cubic: working with development tools, and assessing confidence in a well-calibrated way, so that stated confidence tracks actual accuracy. According to Anthropic's customer case study on the company, cubic selected a Claude model for these two capabilities, and the model it picked was Claude Sonnet 4.